**Month end is always a slog for us with Square clients. When I ask Claude to book the month's sales through Numbers Game – Square, what actually lands in the ledger, and do I get to see it beforehand?**

The Numbers Game – Square plugin, listed in the Claude marketplace as NumbersGame MCP Square, books a month's sales as a summary journal, one per Square location. The journal covers card and cash takings, gift cards, tips, sales tax, refunds and discounts. Each category goes to the income account that the accounting firm chose. You do see it beforehand: according to the plugin's listing, Claude shows the journal first and posts only the journal you were shown. The entries go into the client's QuickBooks Online or Xero books.